A chief financial officer is reviewing a multi-year security budget and asks how soon old, undiscovered flaws in the company's software are likely to become a practical danger. Her argument is that code which has run quietly for years can wait.

Anthropic gave a timeline in its post "Preparing your security program for AI-accelerated offense." It forecast that, within the 24 months following the post, AI models would find vast numbers of bugs that had sat unnoticed in code, possibly for years, and would chain them into working exploits.

The forecast was tied to the pace of AI progress. Anthropic said it would not be long before models with capabilities similar to Claude Mythos Preview, its newest frontier model at the time, were widely available. These were Anthropic's predictions, and they concern exactly the long-quiet code she hoped to defer.